# The `SubagentStop` hook event in Claude Code

`SubagentStop` runs when a subagent has finished responding. In addition to the common hook input, it receives `stop_hook_active`, `agent_id`, `agent_type`, `agent_transcript_path`, and `last_assistant_message`, which contains the text of the subagent's final response. On v2.1.271 or later, a subagent using the `SubagentHandback` tool delivers its report through that tool, and this field then holds only its closing text, if any.

```json
{
  "session_id": "abc123",
  "transcript_path": "~/.claude/projects/.../abc123.jsonl",
  "cwd": "/Users/...",
  "permission_mode": "default",
  "hook_event_name": "SubagentStop",
  "stop_hook_active": false,
  "agent_id": "def456",
  "agent_type": "Explore",
  "agent_transcript_path": "~/.claude/projects/.../abc123/subagents/agent-def456.jsonl",
  "last_assistant_message": "Analysis complete. Found 3 potential issues...",
  "background_tasks": [],
  "session_crons": []
}
```